**Before writing file helpers for a docs-maintenance bot**

An open-source maintainer plans a bot that finds outdated examples in a documentation folder, checks current information online and patches the files. Her to-do list starts with hand-written helpers for searching, editing and downloading.

The built-in agent toolset of Claude Managed Agents (beta) already covers that list with eight tools:

| Name | What it does |
| --- | --- |
| `bash` | Runs bash commands in a shell session |
| `read` | Reads a file from the sandbox filesystem |
| `write` | Writes a file to the sandbox filesystem |
| `edit` | Replaces a string in a file |
| `glob` | Matches files quickly by glob pattern |
| `grep` | Searches text with regex patterns |
| `web_fetch` | Fetches content from a URL |
| `web_search` | Searches the web |

Her bot can locate pages with `glob`, spot stale snippets with `grep` and fix them with `edit`. These tools come from the `agent_toolset_20260401` entry in the agent's `tools`.